# Troubleshooting: Limits to Check in a Create Agent Request

If a request to the Claude API's `POST /v1/agents` endpoint fails, first confirm that `anthropic-beta` contains `managed-agents-2026-04-01`, which this Managed Agents beta requires. Then compare the body against these rules.

**Is the system prompt too large?** `system` accepts up to 400,000 bytes of UTF-8 text. The unit is bytes, so measure the encoded length, for example in Python:

```python
len(system_prompt.encode("utf-8")) <= 400_000
```

**Are there too many tools?** The `tools` array may mix the built-in agent toolset, MCP toolsets and custom tools, but together they may provide no more than 256 tools.

**Is a `web_fetch` domain list malformed?** In the `web_fetch` override (an item in the `configs` of `agent_toolset_20260401`), `allowed_domains` and `blocked_domains` take bare hostnames such as `docs.example.com`. Remove any scheme, port or path, stay within 64 entries, and delete the field if the list is empty, because an empty list is rejected.

**Does a URL filter name a missing tool?** The override's `url_sources.client_tool_results` chooses which custom tools' results supply fetchable URLs. It accepts `"all"` (the default), `"none"`, or an `only` or `except` list. Every name in a list has to be a custom tool in the same `tools` array.

**Is an `only` list empty or repetitive?** Its `tools` array needs 1 to 128 `tool_reference` entries, each with a different name. This value is rejected:

```json
"client_tool_results": { "type": "only", "tools": [] }
```

To allow no tool's results, send `"none"`, the string shorthand for `{"type": "none"}`:

```json
"client_tool_results": "none"
```